**How can I tell if my mod's row above the prompt is missing because I returned a bad tree?**

Check the debug log. In Claude Code, the band above the prompt gives each mod its own row, and an invalid tree from your `ui.render` hook is one reason yours can be missing while another mod's shows. Start a session that writes a debug log:

```bash
claude --debug
```

Search the log for either of these strings:

```text
ui.render hook skipped
does not validate
```

A matching line names what's wrong with the tree, so fix that. If neither string turns up, look at the other causes: the rows together exceeding the band's limits, or another mod hiding or drawing over yours.